An AI agent asked for a design could hand back a flat image or a design that can still be edited. One plugin in the Claude marketplace on claude.com promises the second kind, by giving agents like Claude Code, Codex and PI "a real design engine for genuine, editable designs, not flat images." That claim comes from the listing for CoDesign, which appears there under the spelling "Codesign".